**The Enterprise Admin API key compared with a person**

An Enterprise Admin API key, created by a Claude Enterprise organization's primary owner in claude.ai, has a wider reach over project tags than a person does. Used with the beta project tag endpoints, it can read and set tags on private claude.ai projects as well as others. Project tags are labels such as `cost_code` set to `CC-4410` that classify usage and cost. The relevant scopes on the key are `read:project_tags` for `GET` requests and `write:project_tags` for `POST` requests.